**Applied AI team practices, collected in one guide**

Anthropic's Applied AI team carries out best practices for its customers on a daily basis, and many of these were consolidated into a single guide, according to the guide itself. That document describes them as real practices, and it works through six stages of software development: planning, design, building, testing, deploying and maintaining. It was published on claude.com on August 21, 2026, under the title "The AI-native SDLC playbook," with SDLC meaning software development lifecycle.